**When `claude-opus-5` stopped covering `claude-opus-5-5`**

Listing `claude-opus-5` once permitted `claude-opus-5-5` as well, but from 2026-11-10 an ID permitted just its named version. On the same date, sessions on the Claude API ceased to start where the list held nothing except retired Opus 4 or 4.1 models, which is fixed by adding a current model. Both rules came with Claude Desktop v5.1231.0 for third-party (3P) deployments and concern the `inferenceModels` setting.